Text is the only form of the recording that Anthropic receives in the Claude Cookbook's audio-to-interview-questions example from April 10, 2024. The Python notebook never hands the audio file to Claude for analysis. Converting speech into written words happens earlier, in a separate call to a third-party transcription service, and Claude works from the transcript that call produces. The service doing the speech-to-text step is Deepgram.